The court-ready draft from the `status` skill of Anthropic's legal-clinic plugin (repository anthropics/claude-for-legal) is formatted per local rules. It has a caption, a signature block for the student attorney under the professor's supervision, and a certificate of service if it is filed. A banner at the top reads "Court filings ALWAYS require professor review before filing," and the draft ends with a verification note:

```markdown
[VERIFY: caption format, local status report requirements, service
requirements — per current [Court] rules]
```